**New to Claude Code mods. Where my spinner should be, I see `my-mod: Client client/spinner.js: the module failed without a message`. That tells me nothing. How do I debug it?**

The line is unhelpful because the error itself carried no text. Your mod's `Client`, here the module `client/spinner.js`, failed with an error that has no message, as happens with:

```js
throw new Error()
```

Locate that throw in the `Client`'s code and add a description:

```js
throw new Error("spinner has no frames")
```

Claude Code then shows your message in the line. If you remember seeing plain `Error` as the reason in this situation, that's what releases before v2.1.289 displayed.